**Can I send a Claude Cowork live artifact to an outside client, or restrict it to just two coworkers?**

Neither is possible. For live artifacts, which are artifacts made in Claude Cowork before August 19, 2026, sharing stays inside your organization. No external or public links exist, so a client outside the organization can't be given access that way. There's also no per-person recipient selection, so you can't name two coworkers as the only viewers. Access depends on the link: anyone in your organization who has it can open the artifact, including someone you didn't send it to directly.